`IMeetingAICompanionQueryHelperEvent`, the event interface for AI Companion's AI Query feature in the Zoom Meeting SDK for Windows, includes four request-handling callbacks besides its state and answer callbacks. Each receives its own handler type. The Zoom plugin's AI Companion example in anthropics/knowledge-work-plugins overrides all four with empty bodies:

```cpp
void onReceiveRequestToEnableQuery(
    IMeetingApproveEnableQueryHandler* pHandler) override {}
void onReceiveRequestToStartQuery(
    IMeetingApproveStartQueryHandler* pHandler) override {}
void onQueryEnableActionCallback(
    IMeetingEnableQueryActionHandler* pHandler) override {}
void onReceiveRequestToSendQuery(
    IMeetingApproveSendQueryHandler* pHandler) override {}
```